**Q: My ticket only says "integrate with Claude Models on Google Cloud". That's specific enough to start coding, right?**

It isn't. Without a parenthetical, "Claude Models on Google Cloud" covers two offerings. One is "(Anthropic managed)", the Anthropic-operated Claude API reached through a Google Cloud project. The other is "(Google managed)", which is Claude on Google's Vertex AI, with its own endpoints, request format and feature set. Plain "Google Cloud" is equally ambiguous.

Check for evidence first. A client name containing `GoogleCloud`, the host `claude.googleapis.com` or roles like `roles/claude.user` indicate the Anthropic-managed offering. A client name containing `Vertex`, a host containing `aiplatform` or Google's own Vertex AI roles indicate Vertex AI. If none of those settles it, ask the ticket's author which one they use.